**Searching a polyglot codebase for Claude Opus 5.6**

Finding every call to Claude Opus 5.6 across PHP, Ruby and Rust code may take more than one search term, since each Claude SDK can express the model in its own style. PHP code can pass a hyphenated string to the `model:` argument. Ruby code can use an uppercase constant with underscores. Rust code can use a mixed-case name on the `Model` type.

```php
'claude-opus-5-6'
```

```ruby
Anthropic::Model::CLAUDE_OPUS_5_6
```

```rust
Model::ClaudeOpus5_6
```

All three forms select the same model, whose ID is `claude-opus-5-6`.